**The resources array of client.beta.sessions.create**

`resources` is the array through which a memory store is attached to a Claude Managed Agents (beta) session. A memory entry has `type` set to `memory_store`, the `memory_store_id`, an `access` value such as `read_write`, and `instructions` for Claude. In this Python example, `agent`, `environment` and `store` were created earlier:

```python
session = client.beta.sessions.create(
    agent={"type": "agent", "id": agent.id, "version": agent.version},
    environment_id=environment.id,
    resources=[
        {
            "type": "memory_store",
            "memory_store_id": store.id,
            "access": "read_write",
            "instructions": "Check it at the start of every conversation.",
        }
    ],
)
```